`limit=10` in a Python SDK call to the Claude Admin API means ten items per page. It does not cap the results at ten. The list calls for users, invites, workspace members and API keys all behave this way: iterating over the returned object automatically fetches more pages as needed. An organization with 25 invites therefore prints all 25 from the loop below.

```python
client = anthropic.Anthropic()

invites = client.organization.invites.list(limit=10)

# More pages are fetched automatically.
for invite in invites:
    print(f"{invite.id}: {invite.email} ({invite.status})")
```